Checking in on a reply and producing a daily newsletter are both proactive work for an always-on agent. The first is a follow-up, a deadline the agent gives itself; the second is a schedule, a task recurring on a known cadence. Their schemas can be similar, though schedules additionally record recurrence. Because the event inbox is reserved for events that are ready to be worked on, both kinds are kept in a separate durable store, usually a database table. Anthropic's "Building always-on agents" calls this primitive timers, which enable proactivity in combination with the inbox.